**Our router picks among several Claude models on Amazon Bedrock. Is support for user profile IDs model-specific?**

There is a single exception. Every model on Amazon Bedrock accepts a user profile ID except Claude Opus 4.1. A Claude Opus 4.1 request that carries the ID can fail with a `400`, so have the router omit `user_profile_id` whenever it selects that model, and keep sending the field for the others.

The tradeoff is attribution. A request sent without the ID isn't attributed to an end customer, so the traffic that you route to Claude Opus 4.1 stays unattributed. Separately from the choice of model, batch inference jobs should also go out without the ID.